Error logs for a sailing regatta's results tool show a puzzle. Race officers sometimes press "stop" on an AI helper that is no longer working, and some of those presses fail with a 400 while others succeed and change nothing.

Both outcomes are expected in Claude Managed Agents (beta). Each helper works in a child session thread, and the button sends a `user.interrupt` event naming it through `session_thread_id`. The result depends on the thread's state:

- A child thread that is idle with stop reason `end_turn` or `budget_reached` ignores the interrupt, which is a no-op.
- A terminated thread causes the request to return a 400 error.

The silent presses need no handling. For the failures, the developer can check each thread's `status` before enabling the button and still handle the 400 error when it occurs.